**We've got two jobs that need JSON matching a schema: a huge product catalog to categorize, and a chat widget that should show results as they come. Does Claude's structured outputs feature handle both?**

Yes, through two compatible features. For the catalog, use batch processing, which runs structured outputs at scale at a 50 percent discount. For the widget, use streaming, which delivers the structured output in pieces.

Streaming comes with a few things to handle in the client. The size of the pieces might change, and some values can arrive all at once. Check the stop reason in the `message_delta` event before using the result, since a refusal or the token limit can end a response early.